A contributor wondering where early Model Context Protocol (MCP) infrastructure work should begin has two starting points: the repositories of services that already exist, and the GitHub repository `modelcontextprotocol/access`. Building on these matches the broader principle that infrastructure which works well should stay in place. The instruction to base initial work on them comes from the charter of the MCP Infrastructure Working Group.